At startup, an agent in the Claude Managed Agents beta learns three things about each skill in a mounted GitHub repository: what it is called, its description, and where it lives in the sandbox. The full `SKILL.md` and any bundled scripts or resources are read when a matching task comes up. All of this depends on one tool from the agent toolset. That tool is `read`, which is on by default, and an agent configured without it gets none of the repository's skills.